Usage numbers looked healthy for one of Arjun's customers, yet they nearly left. The warning signs had been in a tense call and a pile of escalated support tickets that he never saw. As an account manager, he wants his next risk review to include how customers sound and what they are complaining about.

Two connectors in Claude Cowork bring those signals into a renewal risk audit. The Gong connector reads the last QBR (quarterly business review) and recent call sentiment for each account. Zendesk factors open and recently escalated support tickets into the risk score. Zendesk is optional and is set up as a custom connector, so the audit can run without it.

Arjun sets these up under Customize → Connectors in Cowork, where he controls permissions and access.